LEARNINGS.md, from Anthropic's archived riv2025-long-horizon-coding-agent-demo repository, suggests three diagnostic steps when container logs are missing from CloudWatch. The first is to inspect the `CMD` or `ENTRYPOINT` in the `Dockerfile` and see whether it includes `opentelemetry-instrument`. The second is to add this runtime environment variable and retest:

```
OTEL_LOGS_EXPORTER=otlp
```

The third is to check whether using `logger.info()` rather than `print()` matters, because OTEL (OpenTelemetry) auto-instrumentation patches Python's `logging` module and does not patch `print`.